**Where Claude Code keeps notes across sessions**

A correction you gave Claude can carry over to a later Claude Code session because Claude saves notes for itself. The same notes cover project decisions, your role and preferences, and pointers to information that sits outside the project. Notes are stored per project, in a memory directory keyed by the repository path. This feature is called auto memory, and the per-project directories sit in your home directory under `~/.claude/projects/`.